"Claude for Nonprofits: A Staff Guide to Making Claude Useful on Day One", Anthropic's webinar for nonprofit staff, names four things that attendees leave with. The first is one piece to send this week. The second is one thing to do again next week so it sticks. The third is an understanding of what their organization's AI use policy lets them put into Claude, and the last is a short note for whoever manages their account.